A regional bakery chain has bought a competitor and wants the new staff's email domain attached to its Claude organization. Amara, the operations lead, keeps a spreadsheet of which domains are finished and fills it in by messaging the IT team every few days.

A script against the Claude Compliance API can replace those messages. The activity feed at `GET /v1/compliance/activities` includes the type `org_domain_verified` (object `OrgDomainVerified`), which records that an organization domain was verified. Its `domain` field holds the email domain that was verified for the organization, such as "example.com".

```
GET /v1/compliance/activities?activity_types[]=org_domain_verified
```

The script reads `domain` from each activity in `data` and marks that row as done. Because `domain` is optional and can be null, the script needs a fallback for records without a value. It should also continue requesting pages until `has_more` is `false`, since a short page does not signal the end.